# App Tools and Views in MCP Apps

An MCP App is an interactive UI that an MCP server renders inside Claude. An **app tool** is a tool registered in that app which lets Claude alter what the app displays while a user has it open. A shopping list app shows the idea: the user asks Claude to add milk, and milk shows up in the list on screen. Access to app tools varies, since they aren't available in every organization or conversation.

The place where app tools live is the **view**, which is a single rendered instance of the app's UI in Claude. To give Claude an action in the app, a developer registers a tool in the script that the view runs. Two routes exist for that registration:

- With a schema library, the script calls `app.registerTool`.
- With JSON Schema written by hand, the script sets two handlers, `onlisttools` and `oncalltool`.

Newcomers to the MCP Apps SDK should keep two function names apart, because they look alike and run in different places:

| Function | Where it is called | What it registers |
|---|---|---|
| `registerAppTool` | On the server | The tool that opens the view |
| `app.registerTool` | In the view | An app tool |

Despite its name, `registerAppTool` is not the function for app tools. In the shopping list app, the server would use `registerAppTool` for the tool that opens the list's view, while an `add_item` tool that puts a new entry in the open list belongs in the view and uses `app.registerTool`.